**Retrieving more than 20 organization webhook endpoints**

An organization with 25 registered endpoints sees no more than 20 of them in a default list response from the Admin API. To get the rest, either ask for a larger page, up to 100, through `limit`, or continue from where the page ended by copying `last_id` into `after_id`. The `has_more` flag is `true` when another page exists. With nothing registered, the result is `{"data": [], "has_more": false}`. These rules govern `GET /v1/organizations/webhooks` in the Claude API's organization webhooks beta.